**Worked example: control characters in toml's `_dump_str`**

The run1-toml difference report, kept in Anthropic's code-migration-kit-with-claude-code repository from the kit's first dogfood run, compared two TypeScript ports of toml 0.10.2's `encoder.py`: A followed the migration rulebook, and B was a scratch baseline. Of 14 material differences, nine went to the rulebook, two to B, two were defensible either way, and one was wrong on both sides. That one concerns these calls, whose outputs the report verified:

```text
_dump_str('a\x01b')   Python: "ax01b"      A: "ax01b"
_dump_str('\x01')     Python: IndexError   A: "01xundefined"
```

In the first call Python drops the escape backslash and emits malformed TOML. A copied the corruption, while B emitted valid TOML. Amendment 1 proposed writing the policy into rulebook section S0: when the original produces malformed output or crashes, reproduce it bug-for-bug and mark the site `BUG(port): <repro>`, a third greppable marker beside TODO and PERF. Parity scenarios would assert the defective output, and a fix would ship only in a flagged post-parity patch.

The second call is the both-wrong row. An out-of-bounds index raises IndexError in Python, but JavaScript gives back `undefined`, so A's `parts[1]` was concatenated into the string with zero flags under the rules then in force. B returned valid output and so departed from the parity baseline. Amendment 2 proposed a rule in section S2 that any translated index or `.at()` access whose Python counterpart can raise must either replicate the throw through an explicit bounds check or carry a marker.

Both calls involve `_repr`, the emulation of Python's `%r` that A had to invent. Amendment 10 proposed making it a shared, test-vectored helper with quote-selection rules and an escape table, using the report's verified control-character vectors as fixtures, so fan-out files would not each re-derive CPython repr semantics.